**Q: The Helena by Enrich Labs connector is just a marketing chat, so it can't run code or reach the network from a shell, correct?**

Not correct. Beyond its marketing work, the Helena by Enrich Labs connector can execute arbitrary shell commands, according to its Claude marketplace listing. The commands run in an isolated sandbox, which is a separated execution environment, and the listing states that this sandbox has outbound network access. Anyone reviewing the plugin should count all three points: the commands are arbitrary, the sandbox is isolated, and outbound network access is available from it. This capability sits alongside the connector's main purpose of linking Claude to Helena, an autonomous AI marketing agent.